**Write permissions on the Microsoft 365 card (Claude for Government)**

Write permissions are the choices under **Access**, on the **Microsoft 365** card of the Config page, that let Claude act in Microsoft 365 on a member's behalf from Claude Desktop. They cover actions such as sending mail, creating calendar events and replacing files. Until an administrator selects at least one, the connector is read-only. Three actions need a second step: creating sharing links, publishing pages and editing SharePoint lists also require the matching choice under **Optional tools**. Those tools are off by default and need Claude Desktop 19.9903.0 or later.